**Creating a Managed Agents session without federation**

A developer who hasn't configured Workload Identity Federation can still create sessions in the Claude Managed Agents beta, including sessions that carry file references in `metadata` for a self-hosted sandbox. The Claude API takes more than one kind of credential, so a federation access token in `ANTHROPIC_AUTH_TOKEN` isn't the only route. Among the other accepted credentials is an API key.